**Getting `Download too large` when adding a GitHub repo for Claude Tag plugins. Fix?**

The repository's archive is over the size limit. Registering a repository as a plugin marketplace downloads the whole repository as one archive by default, and that archive can't exceed 512 MiB. When it does, clicking **Create** brings up a dialog saying the repository can't be used as a plugin marketplace, and the message beneath it starts with `Download too large`.

You have two ways out. Move the plugins into a smaller, dedicated repository and register that one, or skip the sync and upload the plugin as a zip file instead.